**Ending an Inference hooks pilot and covering everyone**

*Trial's done. How do I go org-wide, and will my role choices survive?*

Turn **Limit by role** off. That switch, under **Who is inspected** on the Claude Enterprise Inference hooks settings page, controls role scoping for the requests that your AI security server allows or denies. After you confirm, switching it off removes every excluded role, turns **Only selected roles** off, and returns to inspecting everyone.

Keep in mind that the two kinds of scoping don't coexist. An organization uses either excluded roles or selected roles, never both. If you later build an exclusion list and then want **Inspect** on **Only selected roles** again, remove every excluded role before you switch.